`memory_versions` is the path segment for memory versions in the beta Memory Stores API of Claude Managed Agents for Amazon Bedrock. It comes directly after the memory store's ID. A GET request to that path lists memory versions, and a GET request with a `{memory_version_id}` appended retrieves one version.

```
GET /anthropic/v1/memory_stores/{memory_store_id}/memory_versions
GET /anthropic/v1/memory_stores/{memory_store_id}/memory_versions/{memory_version_id}
```